**What goes into the bill for a Claude API request that uses tools? I have my own weather function plus Anthropic's web search.**

Up to three things. First come the input tokens sent to the model, which include whatever you put in the `tools` parameter. Second are the output tokens that the model generates. Third, server-side tools can add usage-based charges of their own.

Your weather function is a client-side tool, so a request that uses it is priced like any other Claude API request: tokens in and tokens out. Web search is a server-side tool and charges per search performed. On the Claude API it costs $10 USD per 1,000 searches, plus standard token costs for the content that the searches bring in.